Rosa runs a small bakery that sells bread subscriptions, and she sends her customer emails through Sequenzy. She already works in Claude most afternoons and wonders whether she can handle that email work there as well.

The Claude marketplace on claude.com lists a plugin for this, called Sequenzy. Its listing describes the purpose as "Run Sequenzy email marketing from Claude," which matches what Rosa wants to do.

She also wants to know who stands behind the plugin before she looks further. The listing answers that in two places. It says "Made by Sequenzy," so the plugin comes from Sequenzy itself, and it carries the label "Anthropic verified." Rosa can read both on the plugin's page at https://claude.com/marketplace/plugins/sequenzy.